Priya has joined a small consultancy that builds phone integrations for clients, and her first ticket asks which permissions an app must request to manage a client's office locations and staff in Zoom Phone. She wants one table that ties each API call to its permission string.

The Zoom plugin for Claude in Anthropic's knowledge-work-plugins repository on GitHub, found under `partner-built/zoom-plugin`, includes such a table. Its OAuth reference file, `skills/oauth/references/granular-scopes.md`, maps Zoom API endpoints to granular OAuth scopes, the permission strings tied to individual endpoints. The file credits developers.zoom.us/docs/integrations/oauth-scopes-granular/ as the origin of the mapping.

Among its Zoom Phone tables, two match Priya's ticket. The Sites group covers endpoints such as "Create a phone site" and "List phone sites", and the Users group covers endpoints such as "Get a user's profile" and "Batch add users".